**Say PlaceCall is on the phone booking dinner for me and the restaurant asks something I never mentioned, like a seating preference. What happens then?**

The question comes back to you. PlaceCall, the plugin for Claude that calls US businesses with an AI caller, handles this case through the chat. When the business asks something that your request didn't cover, PlaceCall asks you in the chat, and then it relays your answer to the call. In your example, you would see the seating question appear in the conversation, type your preference, and PlaceCall would pass that reply along to the restaurant.